**Q: Big projected savings, but nobody in management wants to run it. The ai-readiness skill still marks that Go because of the dollars, right?**

It doesn't. In Anthropic's private-equity plugin (financial-services GitHub repository), the ai-readiness skill labels companies Go or Wait, and it calls ownership "the real gate." If no one on the portfolio company's management team wants the project, the skill tells Claude to mark it Wait regardless of the dollar size. The view behind this rule is that a quick win with no internal owner dies in 90 days. By owner, the skill means someone on the management team who will drive the work, as opposed to a sponsor who will merely "support" it. A Wait comes with a note on what would unblock it.